Some questions a TurboOffice user brings to Claude have nothing to do with a particular real estate deal. The user may want to know which plan applies, what the trial involves, what the cost is, who is paying, or what limits are in place. Unfinished setup is another such topic, for instance a license, the AI assistant, or association forms like GAR. In the Turbooffice plugin from the Claude marketplace, these matters belong to the skill named account.